A password or a card number can still turn up on an iPhone or iPad Home Screen if it is part of text that comes from a connected app. This is the exception to an instruction Claude is given, which is to leave passwords and bank, card, or government ID numbers out of what it displays. The instruction and its exception apply to widgets made with Claude for iOS, a beta available on Pro, Max, and Ultra.